One Enterprise Frontier Safeguards (EFS, in beta) application is enough for an entire company. It normally comes from the organization where the company plans to use EFS or the data retention exemption, which lets an organization that already has Legacy zero data retention use supported Covered Models (models that require data retention) under it. A company that serves customers from a separate organization applies from that one instead. Government agencies are treated differently, with each agency applying separately. On Claude Platform, other Claude organizations can be linked once the application is approved.